**Two runs were paused: one by the budget, one because I interrupted. I bumped the budget and only one came back. Bug?**

That's expected behavior in Claude Managed Agents (beta). Raising or removing the session's budget resumes the dynamic workflow runs that the budget paused. Each of them gets a `workflow_run.status_running`, even a run that had no thread at work, and the session goes back to `running` unless a call is waiting on your client.

A run that your `user.interrupt` paused is another matter. Don't rely on a budget change to resume it. Send a `user.message` asking the agent to resume its runs. Since a `user.message` returns 400 while the session is `idle` with `budget_reached`, the budget change comes first and the message second.